# Version notes: Claude Code flag behavior that changed

A `claude` command can behave differently on two machines that run different Claude Code versions. Four changes affect background sessions, system prompt flags and `--agents`, the flag that defines subagents from the command line.

| Version | Before it | From that version |
| :- | :- | :- |
| v2.1.198 | `--bg` with `-p` or `--print` silently created a background job that could never be attached to | A `--bg and --print conflict` message is printed |
| v2.1.242 | An invalid `--agents` value did not stop the session from starting | `claude` prints `Error: Invalid --agents configuration:` and exits with code 1 |
| v2.1.281 | `--agents` accepted only inline JSON and treated a file path as invalid JSON | With `--print`, `--agents` also accepts the path to a JSON file |
| v2.1.283 | `--system-prompt` with `--system-prompt-file`, or `--append-system-prompt` with `--append-system-prompt-file`, made `claude` exit with code 1 | Each of these pairs combines |

Two of the changes made Claude Code stricter. A script that appeared to work with both `--bg` and `-p` was producing unattachable jobs on versions before v2.1.198, and it now gets a message. A launch with faulty agent definitions used to proceed. It now stops and lists what failed, and you fix each listed problem and rerun the command.

The other two changes made Claude Code more permissive, so the trouble appears on older installs. This command needs v2.1.281 or later, and it needs `-p`:

```bash
claude -p "<task>" --agents ./agents.json
```

Likewise, passing `--append-system-prompt` together with `--append-system-prompt-file` fails before v2.1.283, with a message that names the pair you combined. On those versions, keep one form of the flag and drop the other.